"Can we just throw this away?" asks Wen, a junior lawyer at a software company, after reading a demand letter that seems to have no basis at all. Her supervisor points her to the `/demand-received` skill from the litigation-legal plugin in Anthropic's claude-for-legal repository.

Its Option D is called ignore + preserve. The option fits when the demand is frivolous or when its deadline does not create legal prejudice. Two cautions come with it. Silence can be used against the recipient in some contexts, and the skill gives account stated as an example. A legal hold is also still required, even when no reply goes out.

The next step is to issue the hold if one is not already in place, then log the demand and move on. The hold is issued with this command:

```
/legal-hold --issue
```